**Our sandbox Dockerfile hasn't changed, so why rebuild?**

*We maintain our own sandbox image for self-hosted Claude Managed Agents on Kubernetes. It's been stable for months and I'd rather not touch it during an upgrade.*

An unchanged image can become outdated once you move to a new release, and with an outdated image, sessions can lack features or fail to start. For that reason, running your own sandbox image on Kubernetes adds a step to every upgrade.

Begin by comparing your Dockerfile with `kubernetes/sandbox/Dockerfile` in the new release's archive. Use the copy from the new archive, since that is the version you are upgrading to. After the comparison, rebuild your image and push it. The default timing for this work is while the old release is still running.